**Is there a Claude plugin that can debug RPG Maker games? And does it cost anything?**

Yes. Living World Kit Lite for RPG Maker is a plugin made by oasis-b and listed in the Claude marketplace on claude.com. Its listing says that with the plugin, Claude finds the bugs in an RPG Maker MV or MZ project and shows how to fix them. On cost, oasis-b describes the plugin as "Free and read only." Read only means that Claude examines the project and explains each fix, while the project files themselves are not edited by the plugin. The two RPG Maker versions that the listing names are MV and MZ.